**Where an agent's prompts, tool calls and responses are recorded in the Claude Agent SDK**

As an agent built with the Claude Agent SDK works through a task, a record accumulates: your prompt, each tool call, each tool result, and each response the agent gave. This record is written to disk by the SDK itself, with no action from the developer, and the reason for saving it is to let you come back to the run afterward. The Agent SDK's name for this accumulated conversation history is a session.